**Showing a Foundry reply as it arrives in a plain Python script**

Kenji wrote a command-line poetry toy for a coding club. It calls Claude through Foundry, but the terminal stays blank until the whole poem is finished, and the students assume it has frozen. His workaround is a spinner animation.

Streaming fits better, since it hands over the text in pieces. With the synchronous `AnthropicFoundry` client in the Anthropic Python SDK, Kenji opens `client.messages.stream` in a `with` block and loops over `stream.text_stream`:

```python
from anthropic import AnthropicFoundry

client = AnthropicFoundry(
    api_key="...",
    resource="my-resource",
)

with client.messages.stream(
    model="claude-sonnet-5-6",
    max_tokens=1024,
    messages=[{"role": "user", "content": "Write a haiku about programming"}],
) as stream:
    for text in stream.text_stream:
        print(text, end="", flush=True)
```

Each `text` value is printed with `end=""` so that the pieces join without added line breaks, and `flush=True` pushes each one to the terminal immediately.